**Q: I've been telling my team that "soft-deprecated" in MCP is a gentler tier below "deprecated". Is that still accurate?**

Drop that distinction. SEP-2596 (created 2026-04-17) retired the term "soft-deprecated" from the Model Context Protocol specification and reclassified its existing uses as Deprecated. The policy has only three feature states, Active, Deprecated and Removed, with no softer tier between them.

The label had been applied, for example, to the `includeContext` values `"thisServer"` and `"allServers"` in `sampling/createMessage`. Anything that carried it falls under the Deprecated expectations: new implementations SHOULD NOT adopt it, and existing ones SHOULD migrate before the earliest removal date. SEP-2596 is Final and kept as a historical record, so the current specification and its changelog are the authority.